A product lead named Ingrid wants objective signs that native file selection for Model Context Protocol (MCP) tools has matured, so that she can schedule support in her legal-research app without relying on rumor.

The MCP File Uploads Working Group sets four success criteria that she can track:

- An accepted SEP (specification proposal) defining the file input descriptor and the wire encoding.
- Reference implementations in at least two Tier-1 SDKs.
- At least one production host rendering a native file picker from the descriptor.
- Conformance test coverage for the new schema keyword.

The TypeScript SDK is the first reference implementation planned, and the champion for a second Tier-1 SDK is listed as TBD. On the first criterion, the group's charter, last changed 2026-10-21, shows SEP-2356 as Draft.